"Agentic loop" and "agentic turn" mean the same thing in the Claude API's task budgets feature (beta, header `task-budgets-2026-03-13`): everything Claude does in response to one user message that carries no tool results. That turn is what the budget measures. It is not tied to a single API call, because one turn can span several requests. When claude-opus-5-6 calls a tool and the client sends the result back in a new request, both requests belong to the same turn and draw on the same token budget.